Yusuf works on tooling at a game publisher that is tidying its Zoom chat after two teams merged. His script should show which channels sit in each common area and then relocate some of them. He generated his permission list by appending `:admin` to every name, and one result does not appear in the documentation.

The areas are Zoom Team Chat shared spaces, and the granular OAuth scopes reference in the Zoom plugin for Claude (in Anthropic's knowledge-work-plugins repository) shows the exception. "List shared space channels" has two scopes, meaning OAuth permission strings: `team_chat:read:list_shared_space_channels` and `team_chat:read:list_shared_space_channels:admin`. "Move shared space channels" has just one, `team_chat:update:shared_space_channels`. Among the Shared Spaces endpoints it is the only one listed without an `:admin` variant, so Yusuf should use the unsuffixed string for the move.